**Q: How do I get a participant's video into my window with the Zoom Video SDK for Windows, and does my own preview need different code?**

A: Use the Canvas API, where the SDK renders into your window handle. Get the user's canvas, subscribe with an aspect and resolution, check the result, and unsubscribe when done:

```cpp
IZoomVideoSDKCanvas* canvas = user->GetVideoCanvas();
if (canvas) {
    ZoomVideoSDKErrors ret = canvas->subscribeWithView(
        hwnd,
        ZoomVideoSDKVideoAspect_PanAndScan,
        ZoomVideoSDKResolution_Auto
    );
    if (ret == ZoomVideoSDKErrors_Success) {
        // SDK is now rendering to your window
    }
}

canvas->unSubscribeWithView(hwnd);
```

Self preview follows the same pattern. The Zoom plugin's video-sdk/windows skill shows `myself->GetVideoCanvas()` for your own video and `remoteUser->GetVideoCanvas()` for a remote user, each followed by `subscribeWithView` with its own window handle.